# Worked Example: Finding the Request for a Meeting's QoS Summary

A developer working with the partner-built Zoom plugin for Claude, from the repository anthropics/knowledge-work-plugins, wants to list the QoS Summary for the participants of a Zoom meeting. The plugin's QSS reference file gives what is needed to form the request.

**Step 1: find the operation.** Under the Dashboards tag, one of the groups into which the Zoom QSS API's operations are sorted, the entry summarized as "List meeting participants QoS Summary" matches the goal. Its operation ID is `dashboardMeetingParticipantsQOSSummary`, and its method and path are:

```
GET /metrics/meetings/{meetingId}/participants/qos_summary
```

**Step 2: add the base URL.** The reference gives `https://api.zoom.us/v2` as the base URL for the QSS API. Joining it to the path produces the full request, in which `{meetingId}` is a placeholder to be filled in:

```
GET https://api.zoom.us/v2/metrics/meetings/{meetingId}/participants/qos_summary
```

The canonical OpenAPI JSON for this product area is at https://developers.zoom.us/api-hub/qss/methods/endpoints.json.

**Step 3: confirm the scopes.** According to the reference, Zoom defines scope names per operation and frequently uses granular scope names. The developer therefore opens the Zoom API Hub page for this operation and reads the exact scopes there before implementing anything.

**Step 4: consult the examples for orchestration.** The rest-api skill's `examples/` directory is the place for orchestration patterns. It is not the canonical source of path names, so the developer keeps the path found in step 1, because the QSS reference is the file intended for endpoint discovery and inventory.